Final pay falls due on the last day in California and on the next regular payday in New York, according to the README of the Employment Counsel Plugin in Anthropic's claude-for-legal repository. The README uses that contrast between two states as its example of what the `employment-legal` plugin knows. Its name for this capability is jurisdiction awareness, and it states, "Jurisdiction awareness is the whole point."